**Is INC-2001 in Anthropic's oncall-kit repo a real incident? I was browsing the code and found what looks like an actual chat log with names in it.**

It's made up. The On-Call Kit repository (`anthropics/oncall-kit`) keeps fictional incident threads as test fixtures under `test-fixtures/corpus/threads/`, and `INC-2001.md` is one of them. Its heading states this outright: "INC-2001 — 2026-05-04 (FICTIONAL — test fixture)". The file imitates a CI on-call chat thread, in which a character named Jordan Lee reports a problem and another, Priya Shah, investigates it. The people, timestamps and metric readings all belong to the invented scenario, so nothing in the thread describes an outage that actually happened. The kit itself, a reference implementation for putting Claude in a team's incident channel, is not maintained and does not accept contributions.